**Token storage advice in the Zoom plugin**

The token-lifecycle guide in the OAuth skill of the partner-built Zoom plugin (anthropics/knowledge-work-plugins) makes two storage recommendations for tokens obtained through Zoom's User OAuth and Device Flow. First, the tokens belong in a database, stored per user. Second, they should be encrypted at rest, meaning while they sit in storage, and the guide names AES-256 as the minimum for that encryption.